Suppose a host and a Tunnels API key both might be exposed, and your Claude Enterprise research preview MCP tunnel displays "Use connect tokens for this tunnel" or a **Beta token**. The host case is handled ahead of the key case, as a cluster or an Owner's account would be. Neither starts until an Owner has revoked every active Tunnels API key. That opening step applies even when just one of the four could be exposed, and its control is **Manage keys**, under **Tunnels API** on the **Tunnels** page.